**Q: I'm new to this and a bit lost. Is there a library for pulling live audio and transcripts out of Zoom, or do I have to write all the socket code myself?**

There is a library, and it is the recommended route. The `zoom-rtms` skill, in the partner-built Zoom plugin of the GitHub repository anthropics/knowledge-work-plugins, describes two ways to connect to Zoom Realtime Media Streams (RTMS). The SDK, `@zoom/rtms`, suits most use cases and has low complexity because it handles the WebSocket work for you. The alternative is a manual WebSocket implementation, which suits custom protocols and other languages. The skill rates it high in complexity, since you implement the full two-phase protocol: a signaling WebSocket first, then a media WebSocket.